Occasionally a version uploaded through the Claude Enterprise Plugins API stays unserved even though its plugin has no pin, meaning nothing holds the plugin to a chosen version. The situation is rare, and it can arise while another version, saved in claude.ai, is still awaiting its content scan. The upload can be served by hand, at the cost of pinning the plugin. That is done by sending the uploaded version's ID as `served_version_id` to `POST /v1/organizations/plugins/{plugin_id}`.